"Setup SSO" is the button in the Authentication section that starts connecting single sign-on (SSO) for Claude to a company's Identity Provider (IdP); it may instead read "Manage SSO." On Team and Enterprise plans, an Owner or Primary Owner finds it under Organization and access at claude.ai/admin-settings/organization. In Claude Console, an Admin finds it under Identity and access at platform.claude.com/settings/identity, a page that appears only after working with Sales to enable SSO or completing a merge proposal. The admin follows the guide for their IdP, and the last prompt is to Test Single Sign-on, which confirms the configuration succeeded without errors.